**The environment as the answer in agent evals**

"The environment is the answer" is the grading principle for agents that change things, such as a Claude coding agent. The task runs in a disposable workspace, and code scores whatever the agent left there. The transcript is only narration, so a judge that reads it is grading the story of the work. A rubric or pairwise judge is added solely for taste dimensions that a programmatic check cannot see, like readability, how minimal the diff is, or the quality of the PR description.